**Decoded token says `"ver": "2.0"`. Which issuer do I pick in the Claude Console?**

*AKS pod, Entra Workload Identity, Connect workload wizard open on the Microsoft Entra tile.*

Switch the **Token issuer** selector to **v2.0 (login.microsoftonline.com)**. You have to change it yourself, because it starts on v1, a default intended for tenants whose existing app registrations emit v1.0 tokens. The federation issuer, Anthropic's record of your Microsoft Entra tenant, should then contain:

```json
"issuer_url": "https://login.microsoftonline.com/<TENANT_ID>/v2.0"
```

Fill in `<TENANT_ID>` with your Entra tenant ID and compare the result with the `iss` claim in the token you decoded. The registered `issuer_url` must match `iss` exactly for the exchange with the Claude API to succeed.